# An ambiguous ticket, step by step, with Claude Fable 5.1

The ticket reads: "Let users export their orders." The repository already has a CSV helper used by two other export buttons. The ticket names no format, so CSV, JSON and PDF are all conceivable.

**Without guidance.** Given an open-ended feature like this, Claude Fable 5.1 builds what was asked and sometimes goes further. It might extend behavior the ticket left unmentioned, fix adjacent code, or commit more test files than the change warrants.

**The instruction.** Anthropic suggests a scope instruction that begins with these two sentences:

```text
If, while working or testing, you find a pre-existing bug, a performance concern, or behavior the task doesn't mention, don't fix, optimize or extend it in this change unless the requested behavior cannot work without it; report it as a follow-up in your summary. Where the task is ambiguous, implement the reading its wording and the surrounding code most directly support, state that assumption in your summary, and don't build for the other readings as well.
```

**What it asks for on this ticket.**

1. Pick the format. The surrounding code points to CSV, so the model implements CSV only and records that assumption in its summary. JSON and PDF are not built alongside it.
2. Suppose the orders query is slow. Export still works, so the slowness is reported as a follow-up and left alone.
3. Suppose the CSV helper crashes on an order field the export needs. The requested behavior cannot work without a repair, so this fix is allowed.

The instruction ends by saying that it covers extras only and that every requested behavior must be implemented completely. With the full instruction, Claude Fable 5.1's unrequested additions and committed test code fall substantially, and task success shows no measurable change.